**Q: `mcp_servers` is blocked org-wide for us. Any remaining route to MCP tools with Claude?**

Yes: run the Model Context Protocol (MCP) client yourself. The Claude Console setting **Allow access to the MCP connector** governs the beta MCP connector, and it has no effect on MCP clients that you operate. Pair your own client with the Anthropic SDK's client-side MCP helpers, which convert MCP types into Claude API types.

In Python (3.10 or later), install the `mcp` extra:

```bash
pip install "anthropic[mcp]"
```

Then list tools from your MCP session, wrap each one with `async_mcp_tool(tool, mcp_client)`, and pass them to `client.beta.messages.tool_runner()`. Helpers also exist for TypeScript, C#, Go, Java, PHP and Ruby. The Rust SDK has none, so this route doesn't have helper support there.